**Q: I'm new to edtech and trying to understand the problem ClassDojo set out to fix with Claude. Where does teachers' time actually go?**

Brendan Kereiakes, who is Product Lead for Core, Growth & Teacher AI at ClassDojo, addressed this in Anthropic's case study on the company. He said ClassDojo talks to teachers every day and finds them "overwhelmed and under-supported." When ClassDojo examined where teachers' time was going, three major time-consuming activities came up: planning lessons, developing behavior interventions, and writing communications, both internal ones and messages to parents. According to Kereiakes, many teachers report that half their time goes to paperwork instead of instruction, which leads to twelve-hour workdays and burnout.